**Q: My Claude Code cloud session stopped with "Authentication failed while accessing the repository". The repo is on our GitHub Enterprise Server, and our Owner already connected the instance. Why?**

You may not have connected your own GitHub Enterprise account to Claude. An Owner connecting the GitHub Enterprise Server (GHES) instance for the organization is one step, and linking your personal account is another.

To fix it:

1. Go to claude.ai/code and open the repository picker.
2. Select the connect option for your GHES instance to connect your GitHub Enterprise account.
3. Start a new cloud session.

Cloud sessions, which run Claude Code on cloud infrastructure, clone the repository from GHES and push changes back to a branch. GHES support is available on Team and Enterprise plans.